**Do the work item and credentials need handling twice?**

No. The regular manual sandbox stop on self-hosted Claude Managed Agents ends by force-stopping the session's work item (its entry in the environment's queue) and replacing credentials, and you skip both if you've already done them for a pod stuck in `Terminating`. On Kubernetes that path lists pods, matches each to a session, ends the processes, checks the pod, force-stops the work item, weighs powering off the node, and revokes and replaces credentials. Those seven steps form the `Terminating`-pod procedure.